Missing data and data anomalies go back to the site or sites to be clarified or resolved. Quality control (QC) starts at the data entry system and includes QC checks that run on the database. Each clinical site also carries out its own internal quality management, which an individualized quality management plan describes. This arrangement is the customizable example wording under Section 10.1.8, Quality Assurance and Quality Control, in the NIH/FDA protocol template of the clinical-trial-protocol skill in the anthropics/healthcare repository.